Support agents at a software company attach 1920x1080 screenshots to tickets, and a helper tool asks Claude where the error dialog sits. The developer assumed Claude scales the width to 1568 px, giving 1568x882, and the drawn highlights land up and to the left of the dialog.

The tool calls a standard-tier model, meaning any model other than Claude 4.7 and later. That tier has two caps: 1568 px on the long edge and 1568 visual tokens, counted as `ceil(width / 28) * ceil(height / 28)`. At 1568x882 the image would cost 56 × 32 = 1792 tokens, which is over the cap. Claude instead resizes it to 1456x819, costing 52 × 30 = 1560.

For most photos and screenshots the token cap decides the size, not the edge. The tool should compute the largest aspect-preserving size that fits both caps and scale coordinates from 1456x819.